`new BetaRunnableTool(...)` in the Claude API's PHP SDK takes two named arguments. `definition` is an array holding the tool's `name`, `description` and `input_schema` (a JSON schema written as PHP arrays). `run` is the closure that executes the tool. The class, `Anthropic\Lib\Tools\BetaRunnableTool`, belongs to the SDK's tool runner, a beta helper that calls the closure when Claude uses the tool.

```php
use Anthropic\Lib\Tools\BetaRunnableTool;

$calculateSum = new BetaRunnableTool(
    definition: [
        'name' => 'calculate_sum',
        'description' => 'Add two numbers together.',
        'input_schema' => [
            'type' => 'object',
            'properties' => [
                'a' => ['type' => 'number', 'description' => 'First number'],
                'b' => ['type' => 'number', 'description' => 'Second number'],
            ],
            'required' => ['a', 'b'],
        ],
    ],
    run: fn (array $input): string => (string) ($input['a'] + $input['b']),
);
```